**Q: Does Anthropic's Bedrock package for TypeScript know about structured outputs? I'm on 0.25.0 and wondering whether I need to upgrade.**

You are one feature release short. Version 0.26.0 of Anthropic's TypeScript Bedrock SDK (`@anthropic-ai/bedrock-sdk`), dated 2025-11-14, added support for the structured outputs beta. Your version, 0.25.0, was released on 2025-09-17, about two months before that addition, so an upgrade to at least 0.26.0 is what you are looking for. Keep in mind that what version 0.26.0 added on 2025-11-14 was support for structured outputs as a beta feature.